**Saving a copy of a Claude API invoice from the Console**

To get a Claude API invoice from the Console, a user first logs in with an Admin or Billing role, since invoices are offered to those two roles. One click on "Download" saves the document straight away. The alternative, "View," loads it in a new Stripe tab that also allows downloading. Both options are found under Invoice history.